**Prompts in Model Context Protocol servers**

A Model Context Protocol (MCP) server can offer prompts to the client applications that connect to it. A prompt is a pre-built, high-quality set of instructions: a carefully crafted template that a client can use so that it does not have to write its own instructions from scratch.

The feature can look redundant at first, because users can already ask Claude to do most tasks directly. Someone who types "reformat the report.pdf in markdown" will get decent results. A specialized prompt that has been thoroughly tested, that handles edge cases and that follows best practices gives much better results than that one-line request.

Prompts shift the work of prompt engineering from the user to the server author. The author can spend time writing a prompt, testing it and evaluating it until it works consistently across different scenarios. Users then gain from that effort without having to become prompt engineering experts.

Four benefits follow from defining prompts on the server:

- **Consistency.** Users get reliable results every time they run the prompt.
- **Expertise.** The author can encode domain knowledge in the prompt text.
- **Reusability.** Multiple client applications can use the same prompts.
- **Maintenance.** An update made in one place improves all clients.

The author's goal is a prompt so well crafted and tested that users prefer it over instructions they would write themselves.